A podcast producer wants the AI recap to cover the planning half of a call and end before the hosts start chatting. Greta, building the team's Windows app, needs a stop button that works long after the recap began.

The Smart Summary (AI meeting summary) example for the Zoom Meeting SDK for Windows, in the partner-built Zoom plugin from Anthropic's knowledge-work-plugins repository, keeps the means of stopping for later. `onSmartSummaryStateStarted` delivers an `IMeetingStopSmartSummaryHandler*`, and the example stores it in `m_stopHandler`. That pointer is `nullptr` if the current user can't stop the summary, so `StopSummary()` checks it before calling `StopSmartSummary()` and then resets it.

```cpp
void OnSummaryStarted(IMeetingStopSmartSummaryHandler* handler) {
    m_stopHandler = handler;
}

void StopSummary() {
    if (m_stopHandler) {
        m_stopHandler->StopSmartSummary();
        m_stopHandler = nullptr;
    }
}
```